`claude_code_self_hosted_orchestrator_environment_secret_expiration_timestamp_seconds` reports, as a Unix time, when the environment secret of the Claude Code self-hosted orchestrator expires. The orchestrator is the optional autoscaling process that starts runners as sessions queue. Put a new secret in the file given to `--environment-secret-file` before that time; otherwise Anthropic refuses the orchestrator's polls and the process exits. The Prometheus series requires Claude Code v2.1.346 or later, and self-hosted environments are in public beta on Team and Enterprise plans.